Bash allow-rules in Claude Code are entries in settings files that permit shell commands. According to Anthropic, as of June 2026, 49.5% of active CLI (command-line) users had manually created one, and that share was growing roughly 5 percentage points every 5 weeks. Anthropic said 5% allowed any shell command outright, while another 43% had interpreter rules that are essentially equivalent in practice, such as:

```
Bash(python:*)
Bash(node:*)
```